A community orchestra's volunteer hosts a seating-plan agent and needs one Python script. It should exchange the agent's notes at most every 10 seconds and report removals without applying them.

`EnvironmentWorker` for self-hosted Claude Managed Agents (beta) covers both. `memory_sync_interval=10` sets the shortest gap between memory store syncs in seconds, and `memory_sync_deletions="log_only"` logs deletions instead of making them. Export `ANTHROPIC_ENVIRONMENT_KEY` and `ANTHROPIC_ENVIRONMENT_ID`, and create `/workspace` before starting. `SIGINT` or `SIGTERM` cancels the asyncio task that runs the worker.

```python
import asyncio
import contextlib
import os
import signal
from anthropic import AsyncAnthropic
from anthropic.lib.environments import EnvironmentWorker


async def main() -> None:
    environment_key = os.environ["ANTHROPIC_ENVIRONMENT_KEY"]
    environment_id = os.environ["ANTHROPIC_ENVIRONMENT_ID"]
    async with AsyncAnthropic(auth_token=environment_key) as client:
        worker = EnvironmentWorker(
            client,
            environment_id=environment_id,
            environment_key=environment_key,
            workdir="/workspace",
            memory_sync_interval=10,  # seconds
            memory_sync_deletions="log_only",
        )
        task = asyncio.create_task(worker.run())
        loop = asyncio.get_running_loop()
        for signum in (signal.SIGINT, signal.SIGTERM):
            loop.add_signal_handler(signum, task.cancel)
        with contextlib.suppress(asyncio.CancelledError):
            await task


asyncio.run(main())
```